**The admin added it, but Claude says it isn't there**

Deshawn, a backend developer, is deep in a Slack thread with Claude about a flaky deployment. He asks his admin to give the channel access to the team's monitoring service, and the admin confirms it's done. Back in the thread, Claude says it doesn't have that connection.

With Claude Tag (Claude in Slack), a connection is an admin-added link to a tool or service. Claude isn't told about a connection added after its session started, so in that thread it doesn't list or offer the new service. The connection is usable anyway.

Deshawn has two ways forward. He can stay in the thread and ask Claude to use the monitoring service by name, which works even though Claude never announced it. Or he can start a new thread, which picks up the connection on its own.